**Criteria for rejecting a change in a Claude API latency search?**

A measured latency search tests each change against the baseline (your current setup) and marks it "dropped" in these cases:

- It fails the quality bar by more than the noise.
- It fails the limit on the second wait, the latency measure tracked beside the chosen one, by more than the noise.
- It made the thing it targets measurably worse.

The noise condition matters: quality within the noise of the bar earns "can't tell" and not "dropped". Whichever of the three statuses applies ("kept", "can't tell" or "dropped"), it's recorded with a one-line reason, such as "dropped: under the quality bar by more than the noise".